ruby-lsp, the Ruby language server plugin for Claude Code, lists five supported file extensions in its README: `.rb`, `.rake`, `.gemspec`, `.ru` and `.erb`. These are the file types covered by the plugin, which provides code intelligence and analysis and is kept in Anthropic's claude-plugins-official repository on GitHub.